The Supabase connector is a listing in the Claude marketplace that lets a user manage Supabase projects directly through Claude. Its tagline names three areas: "Manage databases, authentication, and storage". The listing carries an "Add to Claude" link and names the tools that the connector gives Claude, such as `list_projects` and `execute_sql`.